The feature access precedence chain in a Claude Enterprise organization has four levels, and the most restrictive level wins. In order, they are platform-level overrides that Anthropic applies under the contract, the organization-level setting, custom role permissions, and the user-level setting. The chain applies to capabilities, such as chat or web search, and not to admin permissions.